**I copied my Analytics API query with `group_by[]=actor` over to our tenant usage key and it broke. Aren't the parameters the same?**

Most are, but the member parameters aren't. A tenant usage key, a beta feature of Claude for Government, reads usage and estimated cost across a tenant's organizations and doesn't return members' names, email addresses, or IDs. With this kind of key, three Analytics API parameters return a 400 error:

- `group_by[]=actor`
- `actor_ids[]`
- `exclude_deleted_users`

Remove them from the tenant-level request. When you need figures by member, send the query with an organization's key instead.